**Limiting a failure hook to certain tools**

A Claude Code hook that should respond only when particular tools fail, and stay silent for the rest, selects those tools by name in its matcher. Anyone who has written a matcher for `PreToolUse` can reuse that knowledge, because the values are identical. Tool-name matching of this kind is how `PostToolUseFailure`, the event for tools that fail after starting, is scoped.